The claude.com marketplace listing for SEO & GEO & AEO Optimizer - Automations.app recommends a two-step order of use. The first step is a free website audit, available at https://automations.app/seo-optimizer/. The second step is to apply the plugin's 19 skills, which the listing says address technical SEO (search engine optimization), GEO, AEO and AI search readiness.